**I asked Claude for a deck. Why didn't I get a file?**

*Claude usually hands me something to download when I request a presentation. This time I got an artifact. Did something break?*

Probably not. When Claude builds a document with a Skill, one of its task-specific instruction folders, the output is a downloadable file that you can save to your computer or directly to Google Drive. There is an exception. If Claude Slides and Claude Docs are turned on for you, a request for a deck or a document can create an artifact instead. You keep working on that artifact with Claude and export it once you're finished.